`"cache_control": {"type": "ephemeral"}` marks a prompt cache breakpoint. When a Claude Messages API tool loop request ends with turn-scoped system messages (beta, header `mid-conversation-system-clear-at-2026-08-21`), the breakpoint goes on the last `tool_result` block of the `user` message before them. The blocks of a turn-scoped message take no `cache_control`.

```json
[
  {
    "role": "user",
    "content": [
      { "type": "tool_result", "tool_use_id": "toolu_02", "content": "..." },
      {
        "type": "tool_result",
        "tool_use_id": "toolu_03",
        "content": "...",
        "cache_control": { "type": "ephemeral" }
      }
    ]
  },
  {
    "role": "system",
    "clear_at": "next_user_message",
    "content": "Request independent reads in one turn."
  }
]
```

The array above shows only the end of `messages`.